**Which customer-owned storage errors go away if I just wait, and how long do I sleep?**

Two codes in Enterprise Frontier Safeguards (EFS, in beta) call for a pause and a retry, and they come from different APIs.

`storage_not_ready` arrives as a 503 error from the Messages API on Claude Platform, while a workspace's change to your bucket is still taking effect. Try again in a minute.

`authorization_check_unavailable` comes from an Admin API Create Workspace request that attaches your bucket. No workspace was created, so wait the number of seconds in the `Retry-After` header and send the request again.

Keep `workspace_created_incomplete` out of your retry list. That response to Create Workspace means the workspace exists, and the request must not be sent again.